**What exactly is the "Robin (Workplace)" listing I see in the Claude marketplace?**

It's the integration for Robin, a workplace platform that teams use to manage desks, rooms and hybrid office schedules, and to optimize how their workplace is planned and used. Adding "Robin (Workplace)" connects Claude to an organization's workplace, so a user can book desks and plan how the office is used by asking in plain language. A request such as "find me a desk for Thursday" is the kind of everyday phrasing it is meant to handle, and office planning is handled through the same conversational approach.